Picture an export that stored three pages of a local session transcript with `order=desc` before the Claude Compliance API rejected the fourth as too large (`transcript_page_read_limit_exceeded`). The export restarts oldest first, and that pass can return messages it already holds. Sort direction does not change a message's identifier, so the overlap is removed by comparing each incoming message with the stored ones on the `id` field.